Lookups in Dmitri's library catalogue assistant start only after the whole reply has arrived, and he wants them to begin sooner. That timing is the default in the Anthropic Python SDK's tool runner: a reply's tools run after his loop body for that reply ends. Setting both `stream=True` and `run_tools_eagerly=True` makes each tool run as soon as the model finishes writing its call.

```py
runner = client.beta.messages.tool_runner(
    max_tokens=1024,
    model="claude-sonnet-5-6",
    tools=[search_catalogue, place_hold],
    messages=[{"role": "user", "content": "Reserve a copy of Dune."}],
    stream=True,
    run_tools_eagerly=True,
)
```

A call that ran during streaming can't be taken back. If the reply is then cut short, or Dmitri replaces the history, `claude-sonnet-5-6` never gets the result and may ask for the same call again. His `place_hold` tool isn't safe to run twice, so he should defer it with `runner.defer_tool_call()`.